**`allow` under the `auto` policy in Claude Managed Agents**

`allow` is the outcome recorded when the server, applying the Claude Managed Agents `auto` permission policy, determines that a tool call is safe. The call then executes just as it would under `always_allow`, the policy that runs tools automatically, and it never goes to the client for approval. Custom tools are the exception: your application executes them, so the call does reach the client, marked `allow`. A safe call runs before any person sees it, and its effects may not be reversible.